An extracted number far outside what is plausible most likely reflects a unit or transcription error, and it should stay in the output with a flag instead of being discarded. To catch such numbers when a schema gives no `range` of its own, a table of fallback limits is used; these limits check sanity and do not describe normal clinical values. The table is the set of default numeric plausibility ranges in Anthropic's clinical-note-extract skill, found in the anthropics/healthcare GitHub repository.